Claude can be accessed in two ways, according to Anthropic's product overview page: with a Claude account, or through an organization's own cloud provider. The page names three cloud options for the second route. They are Amazon Bedrock, Gemini Enterprise Agent Platform and Microsoft Foundry, listed under the heading of cloud providers.